**Recipe: the tool-handling skeleton that a quiet-agent reminder plugs into (Claude Python SDK)**

A reminder for a silent Claude agent is one extra message in an ordinary tool loop. This recipe sets up the loop the way Anthropic's beta example does.

**Ingredients.** The example runs `claude-opus-5-6` with `max_tokens=16000` through `client.beta.messages.create`, and it types its lists with the SDK's beta types:

```python
tools: list[BetaToolParam] = [
    {
        "name": "read_file",
        "description": "Read a text file from the project.",
        "input_schema": {
            "type": "object",
            "properties": {"path": {"type": "string"}},
            "required": ["path"],
        },
    }
]
messages: list[BetaMessageParam] = [
    {"role": "user", "content": "Find out why app.py fails at startup."}
]
```

Tool results are collected on each step in a `list[BetaToolResultBlockParam]`.

**Method.**

1. Send the request, then append `{"role": "assistant", "content": response.content}` with the content complete.
2. For every `tool_use` block, get the argument with `block.input.get("path")` and build a `tool_result`. Set `tool_use_id` to `block.id`. If the requested file doesn't exist, set `is_error` to true. The example also returns `File not found: {path}` as the content.
3. Check `response.stop_reason`. Any value other than `"tool_use"` ends the loop, leaving the assistant message as the last entry.
4. Otherwise append `{"role": "user", "content": results}`.
5. Last, and only when enough silent steps have accumulated, append the reminder as a turn-scoped system message, meaning a system entry with `"clear_at": "next_user_message"`. The example enables these messages with the beta `mid-conversation-system-clear-at-2026-08-21`.

**Serving note.** The reminder always comes after the user message with the tool results, never between Claude's tool calls and their answers. A step that triggers one therefore adds entries in the sequence assistant, user, system.